**Our `cost_code` tag exists in claude.ai, so I assumed members could attach it to any chat automatically. Wrong?**

There is a step first. An owner goes to the tags page in claude.ai (claude.ai/admin-settings/tags) and sets that tag's **Chats and sessions** setting to either **Optional** or **Required**. After that, members can tag a chat or session that isn't in a project.

Those chat and session tags cover chats as well as Claude Code and Cowork sessions, and they let a Usage and Cost Analytics API report count that work by tag alongside projects. The reports are in beta for eligible Claude Enterprise organizations.